**What kind of prompt actually works in a dream's `instructions`?**

*I've drafted a list of twenty sentence rewrites and wonder if that's the right approach.*

A list of rewrites will mostly be wasted. In Claude Managed Agents Dreams (research preview), the pipeline synthesizes a new memory store from its inputs and does not act as an editor on the store's text. Line-level orders such as "change sentence X to Y" or "fix the count in section Z" generally produce no change.

The optional `instructions` field (`Instructions` in C# and Go) suits three kinds of high-level guidance: focus areas, content to preserve unchanged, and output conventions applied across the store. A good example is "Focus on coding-style preferences; ignore one-off debugging notes." Apply your twenty rewrites to the output store with the Memory Stores API.